**What keeps the work going after the terminal closes**

Omar supports developer laptops at a small studio. An engineer asks him to set up a helper service and a separate login so that her Claude Code tasks survive closing the terminal.

Neither is needed. Claude Code includes a supervisor, a background service that runs background sessions so they keep working after agent view or the terminal is closed. Each session is its own Claude Code process under it. Claude Code starts the supervisor the first time she backgrounds a session or opens agent view (research preview) with `claude agents`.

The supervisor and its sessions authenticate with the same stored credentials as her interactive sessions. To confirm that it is running, Omar prints its state, version, socket directory and worker count:

```bash
claude daemon status
```